**Q: I lead a small study group going through "AI Fluency for Builders" on Claude Academy. What reflection prompts close the user experience lesson, so we can discuss them together?**

Lesson 7, "Discernment for user experience", has two reflection questions. The first is about the design spec each learner wrote: how much of it describes what the interface does, and how much describes how it should feel to use? The second comes after running the accessibility check: did you build with accessibility in mind from the start, or add it at the end? Both refer to work from the Clinic Wait Time Project, Part 3, so members can bring their specs and audit notes to the discussion.